Scenario Analysis is critical new writing of 1,500-2,000 words in Task 5 of Anthropic's initiating-coverage skill. It has four written parts. The Bull Case (500-700 words) covers specific parameters, catalysts, probability and valuation. The Base Case (300-500 words) gives the most likely scenario with its rationale. The Bear Case (500-700 words) covers downside triggers, parameters, probability and valuation. A Scenario Comparison of 200-300 words follows. Claude also inserts `task4_charts/chart_14_scenario_comparison.png` and a table from the model's Scenarios tab, with Bull/Base/Bear columns and key metrics as rows.